**Someone on my team says third-party entries are on their way out of `marketplace.json` in anthropics/claude-plugins-official. True?**

Your teammate has it right. Anthropic's README for anthropics/claude-plugins-official says that `.claude-plugin/marketplace.json`, the file holding the marketplace's plugin entries, is being phased out for third-party plugins. The file will be reduced over time to Anthropic's own plugins, so the README describes a gradual change. The repository itself is described as the home of Anthropic's own plugins. Third-party developers now submit and manage their plugins at claude.ai/directory/manage, and the plugins accepted there are served across Claude products.